"Live streaming makes Claude write broken data," a product manager at a city tourism board concludes, after the walking-tour generator starts logging malformed tool input that nobody had seen before.

The logs are real, but the diagnosis is wrong. The change was `eager_input_streaming: true`, which makes the Claude API stream a tool's input fragments as they are generated instead of buffering and validating each parameter. Broken parameters exist in both modes. Under the buffered default, the server would have delivered the same broken parameter as a single string value. Eager mode moves that failure to the client; it does not create it.

What the team takes on is the handling. The client validates parsed input against the tool's schema, runs tools only when `stop_reason == "tool_use"`, and guards the SDK's parse errors. A client with no way to handle invalid JSON should leave the setting off.